**Q: If inference hooks show my server each governed prompt, what extra could the Compliance API possibly give me?**

Richer data. Two concrete examples are organization settings and full non-text files, which Anthropic's Compliance API returns.

The features do different jobs. Inference hooks act inline, sending each governed prompt to your organization's AI security server before inference so that the server can deny it in real time. The Compliance API retrieves records after the fact, and what it retrieves goes further than what the hook provides.

Mind the access conditions. Settings and file content are available to Claude Enterprise organizations, and those endpoints need a Compliance Access Key carrying the relevant scope. The file endpoints return claude.ai files.